**Which release can create a bundle from a script?**

Marta runs internal tooling at a logistics firm. She wants a setup script that makes a new bundle for each team, gives it a new name when the team reorganizes, and handles its repositories and credentials. Her build machine has version 2.18.0 of Anthropic's `ant` command-line tool, and only part of the job seems possible.

The resource is the Claude Tag Bundle, and the `ant` CLI gained support for it in stages:

- 2.18.0 (2026-12-09) added the repositories and plugins endpoints.
- 2.20.0 (2026-12-14) added read-only repositories.
- 2.24.0 (2026-12-22) added credentials and domains, along with creating and renaming bundles.

Since Marta's script creates bundles, renames them and works with credentials, it needs 2.24.0 or later. A script that needed read-only repositories but none of the 2.24.0 additions would be served by 2.20.0.